**Keeping the old effort level after a model swap**

Overnight, a civil-engineering firm's report checker moved from Claude Sonnet 4.6 to Claude Sonnet 5.6. Its requests had never specified how hard the model should work, and the maintainer assumed that nothing else had moved. The next morning a reviewer asked whether the checker was still configured as before.

It wasn't. That setting is the effort level, and its default changed. A Messages API request to Claude Sonnet 5.6 that names no effort level runs at `medium`. On Claude Sonnet 5.5, Claude Sonnet 5 and Claude Sonnet 4.6, the same request ran at `high`. The requests still succeed, so no error points to the difference.

To stay where it was, the checker has to set effort to `high` explicitly in each request. The maintainer can also run sample reports at several levels and choose from the results.